**Restart procedure for `files.store` (Docker Compose)**

`files.store` sets the file store of the preview Files API, and each change to it on a Compose stack of self-hosted Claude Managed Agents takes this sequence:

1. Stop clients and check that no session is `running`.
2. Wait 1 minute longer than `CMA_SANDBOX_MAX_IDLE`, or 2 minutes if it's unset, so idle sandboxes save their memory store files.
3. Restart:

```bash
docker compose stop sandbox
docker compose up -d --force-recreate cma-server sandbox
```

Start clients only when the server's store test passes and `docker compose logs sandbox` shows `sessions get their files under /mnt/session`.